Claude Models on Google Cloud (Anthropic managed) divides responsibilities between two companies. Anthropic operates the Claude API, while the developer reaches it through their own Google Cloud project. On the Google side, Google Cloud IAM controls access and Google Cloud Marketplace handles billing. The offering launched on October 22, 2026, and fast mode for Claude Opus 5.5 was available on it as of the same date.